**Destroy behavior of skills, memory, vaults and environments**

`anthropic_skill` loses every one of its versions when `terraform destroy` deletes it through the Anthropic Terraform provider. `anthropic_beta_memory_store` is deleted as well, except when the store is archived. Four more Claude Managed Agents types are deleted, not archived:

- `anthropic_beta_environment`: the environment
- `anthropic_beta_vault`: the vault
- `anthropic_beta_vault_credential`: the credential
- `anthropic_beta_memory`: the memory document

Deletion protection, which some resources have and which defaults to on, makes the command fail with an error while it's active.